**Editing a telemetry destination from a script: is an API key enough?**

*We need to repoint our Anthropic organization's telemetry destination and remove an old one. The rest of our admin tooling runs on an Admin API key.*

Not for those calls. A request that creates, changes or deletes a telemetry destination must carry an OAuth token with the `org:admin` scope, and an API key is rejected, even one that starts with `sk-ant-admin`. Both of your operations fall in that group. Put the token in `ANTHROPIC_AUTH_TOKEN`, which the default SDK client and the `ant` CLI read automatically, or send it as `authorization: Bearer`. Because your tooling probably sets `ANTHROPIC_API_KEY`, unset it for this script: with both variables present, the SDK and the CLI pick the API key.